**Leaving the EFS terms screen with only the exemption**

On Claude Platform, an approved company can end setup at the terms for Enterprise Frontier Safeguards (beta) and still get the data retention exemption for eligible organizations marked **Internal use**. That exemption allows supported Covered Models, which otherwise require data retention, under existing Legacy zero data retention. Exiting this way preserves each organization's marked use, creates no new organization, and leaves acceptance open for later. The Verification Portal control is **Finish without terms**, with **Cancel** as the substitute when that button is missing.